**Volume is mounted, but Claude Code still runs first-launch setup**

*I mounted a volume at `~/.claude` in my dev container, which I understood covers all of Claude Code's state. Yet after each rebuild it walks me through first-launch setup again. What did I miss?*

The volume alone doesn't cover everything. Claude Code records that you finished setup in `~/.claude.json`, a file outside the `~/.claude` directory. Unless told otherwise, Claude Code leaves it in the home directory, which the rebuild discards.

Open `devcontainer.json` and confirm that `containerEnv` sets `CLAUDE_CONFIG_DIR` to the exact path where the volume is mounted. For a `remoteUser` of `node`:

```json
"containerEnv": {
  "CLAUDE_CONFIG_DIR": "/home/node/.claude"
}
```

With that variable set, Claude Code writes `.claude.json` inside the volume, and the setup record survives rebuilds.